Every blog post, guide and newsletter at an architecture supplies company waits in Elena's inbox for sign-off. She leads the marketing team, she is the bottleneck, and the queue grows whenever she travels.

Her complaint is almost word for word the question that opens the `content-production` skill in Kowalah, a plugin in the Claude marketplace for marketing team leaders: "How do we get more good content out without it all going through me?" According to its description, the skill helps run, improve or set up how a team takes content through its stages. Those stages go from brief to draft, review, approval, publishing, reuse and measurement. The subject is the team's whole process for content, so Elena would use it to improve the route that pieces follow, with the aim of publishing more good work without each item depending on her.